**Q: We keep a team skill in a Git repo. How do I get Claude Code to fetch the latest copy when a session starts?**

Use a `SessionStart` hook that pulls the repository, falls back to cloning it, and then asks Claude Code to re-scan skills. This script is for a repository with one `SKILL.md` at its root:

```bash
#!/bin/bash

git -C ~/.claude/skills/team-skills pull --quiet 2>/dev/null || \
  git -c protocol.file.allow=never clone --quiet https://git.example.com/your-org/team-skills.git ~/.claude/skills/team-skills

echo '{"hookSpecificOutput": {"hookEventName": "SessionStart", "reloadSkills": true}}'
```

The URL is a placeholder, so replace it with your repository's HTTPS or SSH URL. With `protocol.file.allow=never` in the command, you can't clone from a folder path. The `reloadSkills` output makes the synced skill available in that same session.